A logistics firm's pipeline has two checks on plugin scan results: a Python job that uses an SDK and a newer job that sends raw HTTP requests. For the same plugin, one job flags the scan reason and the other misses it.

The difference comes from the Plugins API for Claude Enterprise, which left beta on December 14, 2026. Responses to requests without the `ce-plugins-2026-09-01` header returned `content_scan.reason` values with underscores, such as `credential_exposure`. SDK and `ant` CLI releases that send the header got hyphens, such as `credential-exposure`.

Code that compares these values should be checked before an upgrade. Normalizing the string handles both forms:

```python
def is_credential_exposure(reason: str) -> bool:
    return reason.replace("-", "_") == "credential_exposure"
```

Requests without the beta header also need a valid `anthropic-version` header.